A veterinary clinic's office manager wants a follow-up call logged as a to-do each time an appointment ends. Her first draft sends just a title, and she asks what else the new item must contain.

The asana-api skill's reference in Anthropic's anthropics/claude-tag-plugins repository covers creation through Asana's `POST /tasks`. The body `data` requires one of `workspace`, `projects` or `parent`, which tells Asana where the task lives. Beyond that, it accepts any of `name`, `notes` or `html_notes`, `assignee`, `due_on` or `due_at`, `start_on`, `followers` and `custom_fields`. Her title-only draft lacks the required location, so adding the workspace fixes it.

```
POST /tasks
{"data": {"workspace": "WORKSPACE_GID", "name": "Call owner about Biscuit", "notes": "Ask how the recovery is going"}}
```